# How to build a timeline for one Claude Code agent proxy profile

An agent proxy profile is a reusable bundle of access policy bound to parts of an organization. To follow one profile, filter the Compliance API activity feed by type and keep paging until `has_more` is `false`:

```
GET /v1/compliance/activities?activity_types[]=ccr_agent_proxy_profile_unbound
```

Retrieve the other types used below through the same `activity_types[]` filter, then summarize each activity in Python:

```python
def line(a, profile_id):
    if a.get("profile_id") != profile_id:
        return None
    t = a.get("type")
    if t == "ccr_agent_proxy_profile_unbound":
        return f"unbound from {a['scope_kind']} {a['scope_id']}"
    if t == "ccr_agent_proxy_profile_updated":
        added = a.get("plugin_ids_added") or []
        return f"updated; plugins listed as added: {added}"
    if t == "ccr_agent_proxy_destination_deleted" and a["deleted_with_profile"]:
        return f"destination {a['destination_id']} deleted with profile"
    return None
```

1. **Show the scope of an unbinding.** The profile's policy stops applying to Claude Code sessions in that scope. `scope_kind` takes the values "organization", "environment", "account" and "agent".
2. **Word the plugin line cautiously.** `plugin_ids_added` gives identifiers such as "plugin_01HX..." in sorted order, 100 at most. An empty list can mean no plugin was added, but it can also occur when the organization uses customer-managed encryption keys or when that is not known.
3. **Group the cascade under the profile's deletion.** Destinations and rules removed with a profile each emit their own activity, `ccr_agent_proxy_destination_deleted` or `ccr_agent_proxy_rule_deleted`, with `deleted_with_profile` set. One profile deletion yields at most 100 of each type, so a large profile's timeline will not name every destination or rule.